**`agent.thinking` event (Claude Managed Agents, beta)**

`agent.thinking` indicates that the agent is making forward progress via extended thinking. It is a progress signal, not a content carrier. The event has only three fields: `type`, `id` and `processed_at`, the timestamp when the thinking was produced. It is among the session events returned by `GET /v1/sessions/{session_id}/events`.

```json
{
  "type": "agent.thinking",
  "id": "EVENT_ID",
  "processed_at": "2026-01-15T10:00:00Z"
}
```